**Telling your account team about a bucket failure only once**

A bucket failure should be reported to your Anthropic account team one time, yet your server might get the very same `external_storage.failed` event twice. Organization webhooks, a Claude API beta, can deliver one event more than once to an endpoint. The copies are recognizable because they share an identifier. Read it from the event's `id` or from the `webhook-id` header, which hold an identical value, and ignore a delivery when that value has come through before.